An admin at a design studio tried out a new tool by registering it with **Add custom connector…** while filling out Claude Tag's custom connector form. She later removed it from Claude Tag, then noticed the tool still listed in the organization's settings.

This follows from how the **MCP Connector** credential type works: it connects Claude to a connector from the organization's connector library. A new connector registered from the form with **Add custom connector…** is therefore added to that library, on the **Connectors** page at `claude.ai/admin-settings/connectors`, and not only to Claude Tag.

Removing the Claude Tag connector later leaves the library entry in place, which is why she still sees the tool on that page.